**Q: Syracuse's Clementine tool already checks a student's transcript and graduation requirements, doesn't it?**

Not as of Anthropic's case study, which says later phases will integrate transcripts and graduation requirements. Those were planned additions.

Clementine is Syracuse University's natural language class search tool. It uses Claude Opus 4.6 to query millions of rows of enterprise data in real time. A student can ask for an AI class on Wednesday afternoons, for example, and get results contextualized to their schedule and career goals. Anthropic called Clementine the most visible product of the agentic platform that Syracuse's data and AI team built.